**Q: Aren't "ask in the system prompt" and the "quiet agent reminder" really one trick under two names? I'm building on Claude Fable 5.**

They share a goal, but the request goes in different places. Both get more progress updates, the short notes between tool calls that Claude Fable 5 writes less often at higher effort and in long tool-call chains.

In the first, you write the request for updates into the system prompt. In the second, shown in the example "Reminding a quiet agent to send progress updates", your application counts silent tool-calling steps and then sends a turn-scoped system message asking for an update.

Progress updates are in beta. The default `display: "omitted"` leaves them empty, while `display: "updates"` with the `thinking-display-updates-2026-08-18` beta returns their text.